**Total wall-clock time versus model latency**

Total wall-clock time is an optional eval figure, stored separately from model latency when it is useful. The distinction matters because a case's elapsed time can include work done by the eval runner rather than by the model: waiting in a local queue behind a semaphore (a limiter on concurrent requests) and post-processing the response. Neither belongs in the model-latency measurement for a Claude application.